**I'm adding our OAuth server for workload authorization grants on self-hosted Claude Managed Agents. Which fields are mandatory, and how does it know which MCP servers are covered?**

Every entry in `agent_identity.wag.authorization_servers`, the list of OAuth authorization servers asked for an agent's access token, requires two fields. `issuer` is the exact issuer URL that appears in the authorization server's metadata. `urls` holds the URL prefixes of the MCP servers that this authorization server protects, and it determines coverage.

A prefix matches whole path segments on the same scheme, host, and port. For example, `https://mcp.example.com/tools` covers `https://mcp.example.com/tools/search`, but it doesn't cover `https://mcp.example.com/toolshed` or the same path on another port. A prefix that has no path, such as `https://mcp.example.com`, covers every path.